Law clinics vary in how tightly student work is reviewed before it goes out, so Anthropic's legal-clinic plugin offers three supervision styles: formal review queue, configurable flags with informal review, and lighter-touch. Whichever the professor selects governs `/supervisor-review-queue` as well as flag triggering in `/draft`, `/client-letter` and `/status`. Editing CLAUDE.md, the clinic's configuration file, changes the selection afterward. The professor first makes it in Part 3 of `/legal-clinic:cold-start-interview`, which the skill calls its key design question.